Two placements exist for the tool-call batching nudge, the sentence that asks Claude Fable 5.1 to request all independent items in one response. With the Claude API beta header `mid-conversation-system-clear-at-2026-08-21`, it goes in a turn-scoped system message, a `role: "system"` entry with `clear_at: "next_user_message"`, appended directly after the user message that holds the tool results. Without that beta, it goes inside the same user message, as a text block positioned after the `tool_result` blocks.